Two students in the same lab compare plans. One has locked in four project choices and refuses to bend on any. The other has committed to nothing and calls it staying open-minded. Each thinks the other has the problem.

According to the Skill 9 Meta-Framework in the scientific-problem-selection skill of Anthropic's Bio-Research plugin, both do. Its red flags for the parameter stage (Skill 4) mark a project with more than 2 fixed parameters as over-constrained and a project with zero fixed parameters as under-constrained. Either case sends the researcher back to Skill 1, ideation.

The first student's four fixed parameters exceed the limit, and the second student's zero falls short. The range between them matches the Skill 4 checkpoint, which asks for 1-2 meaningful fixed parameters with flexibility maintained.